`clips:read` is a Zoom classic OAuth scope, an app permission described as "View your clips information". Its associated APIs are List all clips, Get a clip, Download a clip, List clip comments and Get collaborators of a clip. The scope `clips:read:admin` has the same description and the same five APIs, with one addition: Transfer task status check. The Clips group of `classic-scopes.md`, in the oauth skill of the Zoom plugin (anthropics/knowledge-work-plugins), lists both.